**Claude Mythos availability on Amazon Bedrock**

Claude Mythos 5.2 (`anthropic.claude-mythos-5-2`) and Claude Mythos 5.1 (`anthropic.claude-mythos-5-1`) are limited-availability models on Amazon Bedrock. Both have Bedrock model IDs like other Claude models, but they're available only to organizations that have been verified through Anthropic's verification programs. The Cyber Verification Program is one example of such a program.